**Glossary: Five Terms for the Claude SDK Tool Runner**

**Agentic loop.** The cycle by which Claude works with tools that you define: a request goes to the API, Claude asks for tool calls, the tools execute, their results go back, and the cycle continues until Claude makes no further calls.

**Tool runner.** A beta helper in the Python, TypeScript, Java, Go, Ruby, PHP and C# SDKs that performs this cycle for you. It sends the requests, notices tool use requests, runs your functions and returns their output to Claude.

**Yielded message.** The assistant message that the runner hands to your code on each iteration. It arrives before the requested tools run, which gives you a point to step in. Because of it, many kinds of control need no hand-written loop. The hooks built around it are features of the SDK helper, so you will not find them among the API's request parameters.

**Error interception.** Looking at a tool's result before Claude receives it. The helper is named `generate_tool_call_response()` or `generateToolResponse()`, depending on the SDK. After inspecting a failed result, you can end the run early or deal with the error in your own code.

**Take-over.** A way, in some SDKs, to deny a tool call from the runner's loop. You examine the call in the yielded message, then send two things yourself: the assistant message and a `tool_result` for every call in it. Put a limit on the number of turns when you do this. A take-over is not a dependable block everywhere. Python and C# still execute the function afterward, and Go offers no take-over, so in those SDKs the check belongs inside the tool function. For human-in-the-loop approval in general, the manual loop is the recommended design.